**401 on Microsoft Foundry in Claude for M365**

Foundry direct, the path where the Claude for M365 Office add-ins call a Microsoft Foundry resource directly, has two credential types, and a 401 error is handled differently for each. With the resource API key, regenerate the key in Azure Portal under Keys and Endpoint. With keyless sign-in, which uses each user's Microsoft Entra ID token, confirm that the Entra app has the Azure Cognitive Services `user_impersonation` permission with admin consent and that `entra_scope` is `https://cognitiveservices.azure.com/.default`.